An investment committee member is tired of reports saying a portfolio differs from a model without showing what the difference does. The portfolio-rebalance-review skill in Anthropic's Claude for Financial Advisors plugin addresses this in Step 2b. Once the household's portfolio exists as a saved portfolio on the analytics platform, the skill runs the allocation, risk and scenario reads, plus the platform's fund-health read. It tells Claude to benchmark the risk read to the closest model that the allocation read returns. The benchmarked call returns tracking error and the active contribution behind it, which turns an allocation difference into its impact rather than just naming it. Every figure remains under the skill's Step 2 reference rule, so it is framed as within or outside its governing reference, never as good or bad.